Can a timed agent run on a self-hosted Claude Managed Agents server work from a repository or an uploaded file? It can't. Such runs come from a scheduled deployment, which you create the same way as on the hosted service once the client points at your own server. The self-hosted server is narrower about inputs, though: a memory store is the one kind of resource that it takes, and a user message is the one kind of initial event.